When a valuation needs a figure that a company's filings do not support, an analyst may prefer to see the gap named rather than filled with an estimate. To ask for that behavior from Claude, include an explicit limit in the due-diligence prompt: direct Claude to use only the uploaded documents and to say so wherever those filings fail to back a number. This boundary instruction keeps the analysis tied to the SEC filings, trial protocol and patents that were actually provided.